**When IG Group compared AI providers, what set Claude apart beyond raw capability?**

According to Anthropic's case study on IG Group, the deciding quality was Claude's understanding of nuance and context, which mattered to a global financial services organization where precise communication is essential. Olga Pirog, who leads IG Group's Data and AI transformation team, said that Claude's natural communication style won over her colleagues. She described it as doing more than supplying information, saying it "challenges your thinking, identifies overlooked areas, and offers valuable suggestions."